**To read analytics across our whole Claude for Government tenant, I assume the only route is a separate key per organization?**

Not for tenant admins at eligible customers. A tenant admin at an eligible Claude for Government customer can create one tenant usage key, and that single key can read analytics across the organizations in the tenant. The tenant usage key is in beta. Anthropic announced it in the Claude changelog on Dec 17, 2026, together with the ability for the same tenant admins to see usage and estimated spend across their organizations on the Analytics page in the tenant admin portal, which is in beta as well.